After inheriting a mail assistant, an office manager opens its panel of automations and sees entries called "test2" and "new one". The folder behind it holds files with equally vague titles, and she cannot tell which to switch off.

These automations are listeners in the email-agent demo of the Claude Agent SDK (anthropics/claude-agent-sdk-demos): TypeScript files that export a `config` object and a `handler` function. The demo recommends three naming habits. The `id` should be descriptive and unique, the `name` should be human-readable because the UI displays it, and the file name should be kebab-case (lowercase words joined by hyphens) and match the listener's purpose.

```typescript
// agent/custom_scripts/listeners/boss-urgent.ts
export const config: ListenerConfig = {
  id: "boss_urgent",
  name: "Boss Urgent Watcher",
  enabled: true,
  event: "email_received"
};
```

Renamed this way, both the panel entry and the file say what the script does.